The icd10-cm-skill in Anthropic's Claude for Healthcare plugin says most miscoding happens at the step of coding to the documented specificity, and it tells Claude not to hedge on a diagnosis. Claude is never to list sibling codes, candidate alternatives, or a category plus its children for the same diagnosis. It is to commit to the single ICD-10-CM code that the documentation supports. If it is torn between two codes for one diagnosis, the skill says the documentation is undetailed and the unspecified code wins.